A full-stack developer is tracing a slow page through metrics, logs, traces and a SQL table, all via Grafana. The field that held his metrics query turns out not to be the one his database query needs.

In Grafana's `POST /api/ds/query`, each datasource type has its own query fields. The grafana-api skill reference in Anthropic's claude-tag-plugins repository lists them:

- `prometheus` uses `expr` (PromQL), with `instant: true` for a point in time or `range: true` for a range query.
- `loki` uses `expr` (LogQL), `queryType` of `range` or `instant`, and `maxLines`.
- `postgres`, `mysql` and `mssql` use `rawSql`, with `format` of `table` or `time_series`.
- `tempo` uses `query` (TraceQL) and `queryType`.
- `graphite` uses `target`.

These fields sit beside `refId` and `datasource` in each `queries` entry, so his SQL entry needs `rawSql` where his Prometheus entry has `expr`.